**Plugins or Customize in the Claude sidebar**

**Plugins** and **Customize** are the two names under which the Claude sidebar may show the place to open a plugin; use whichever one appears in yours. Opening a Claude Science plugin there shows the websites that the plugin uses. It also shows the terms for the plugin's databases and software. Claude Science is the set of plugins that you turn on in Claude.